**Q: Anthropic approved us through our vendor's link. I can't find any terms to sign for the data retention exemption. Is it already active?**

There are no terms to accept for the exemption, but approval alone doesn't make it active. The data retention exemption lets Covered Models, the Claude models that require data retention, run under your vendor's Legacy zero data retention (Legacy ZDR).

Tell the vendor that your company is approved. The exemption applies once the vendor moves your requests, so ask the vendor when that is done. It also applies only if the vendor has Legacy ZDR and has completed its own steps with Anthropic, and it doesn't cover Cyber Verification Program requests.